**Archiving: what to update first**

Archiving a Claude Code cloud environment affects the things that depend on it, so update them beforehand:

* **Cloud scheduled tasks**: point any that use the environment at another one, because archiving turns them off.
* **Running sessions**: let those that use the environment's network secrets (stored API keys or tokens) finish, because archiving can end their access.
* **Unwanted secrets**: delete them, because they can stay stored afterward.